On the Claude API, organization webhooks (beta) can report changes in the availability of a customer-managed encryption key (CMEK), the key an organization holds in its key management service. One event can arrive after someone disables a key or removes Anthropic's access to it, and another arrives when the key works again. Coverage isn't complete: some cases send no event, so an encryption key event might not arrive.